Before recommending a marketing add-on for Claude to her director, an operations coordinator named Hana wants a plain inventory: what it connects to and which jobs it covers.

For the Kowalah plugin, the "What's included" part of its Claude marketplace listing answers both questions. There is a connector named Kowalah, which connects to mcp.kowalah.com. There are also skills, each named for the marketing job it handles. They include `buyer-enablement-tools`, `campaign-planning`, `churn-reduction`, `content-production`, `customer-advocacy` and `customer-interviews`. Each skill's description opens with the question or need it addresses; `churn-reduction`, for example, begins "Which customers are at risk, and what do we do?" Hana can pass along the connector's address and match these skill names against the work her director's team does.